**400 error on a supported model with HIPAA readiness enabled**

*Our organization has HIPAA readiness enabled. I'm on `claude-opus-5-6`, which supports async tools, yet the Messages API returns a 400 as soon as I add the wait tool. Would another model help?*

Switching models won't help, because the restriction applies to the organization. Async tools aren't available to an organization with HIPAA readiness enabled. A request returns a 400 error if it has the wait tool (`wait_20261101`), a running result (a `tool_result` with `status: "running"`), or a late result (a further result for a call that already has its first one). Remove those and answer each call with an ordinary result. Claude then gets a turn's tool results once the slowest call returns.